**Q: Walk me through it: I have an idea, so how do I turn it into an intent.md the way Anthropic's AI-native SDLC playbook describes?**

A: The playbook gives five steps for producing this markdown proto-spec:

1. Describe the problem to Claude in your own words. No formal language is required.
2. Brainstorm until the idea is concrete, while Claude asks what an analyst would ask: scope, users, constraints and what success looks like.
3. Ask Claude to write the result as intent.md using your organization's template.
4. Correct anything Claude misunderstood.
5. Commit the file to the shared home, where the author and timestamp join the record and the product owner picks the idea up.